**The "Possible duplicate" tag**

The "Possible duplicate" tag appears next to a submission in a Claude Team or Enterprise organization when the item looks like a skill or plugin the organization already has. It works without any setup. Reviewers are the only people who see it, and the submitter does not. The tag is a note and does not prevent approval. Duplicate checks don't run for organizations with HIPAA, zero data retention, FERPA, or customer-managed keys.